The Read tool in Claude Code refuses a file whose extension it treats as binary. Examples include `.xlsx`, `.parquet`, `.heic`, and `.zip`. The error it returns points Claude toward another way of reading the format, such as a skill for that file type or a shell command. An `@`-mention doesn't get around the refusal: when you mention such a file, Claude receives the path but not the contents.